**Q: A prospect is probably growing if its whole industry is growing, so why won't the lead-finder skill in Anthropic's Small Business plugin count that as a reason to call?**

The lead-finder skill treats that as an invented buying signal. A buying signal is the reason to contact a company now, and the skill's bad example reads:

```
Why now: Likely expanding based on industry trends
```

The skill's gotchas file calls this "a guess wearing the costume of a fact." It matters because the owner opens the call with the signal. If the signal is wrong, the call ends immediately. The harm also spreads past that one prospect, since the owner stops trusting every row on the list. Claude is told to cite a specific event or to say that none was found.